**Compliance Settings in the Claude API: One Path, Two Operations**

The Claude API's beta organization endpoints include a resource called Compliance Settings, which belongs to an organization. Two operations act on it, one for reading and one for changing, and both use the path `/v1/organizations/compliance_settings`. The HTTP method decides which operation runs.

```
GET  /v1/organizations/compliance_settings
POST /v1/organizations/compliance_settings
```

The first line is Get Compliance Settings. A `GET` request to this path retrieves your organization's Compliance Settings. The second line is Update Compliance Settings, in which a `POST` request updates them. Because the path is identical in both cases, a developer who knows the address for retrieval also knows the address for updates and has to change only the method.

One of the types defined for Compliance Settings is the `BetaAccessTransparency` object, which tells you whether Access Transparency is on. Its `type` field takes one of two string values, `"disabled"` or `"enabled"`. An object reporting that Access Transparency is on has this shape:

```json
{ "type": "enabled" }
```

When Access Transparency is off, the same field holds `"disabled"`. The `BetaAccessTransparency` object is read-only, so it reports the status of Access Transparency and is not something a caller writes. That restriction holds even though Compliance Settings as a resource has an update operation through `POST`.